Consistency across newly created workspaces doesn't have to depend on each one being configured by hand. On Claude Platform, an organization can enforce its settings for Anthropic Human Review, in which Anthropic's approved reviewers look at automated safety findings, over its new workspaces. It opens its Data retention page (platform.claude.com/data-controls/retention) and sets what is called a workspace policy.